Can the story be built and delivered alone? Are its details open to discussion rather than fixed like a contract? Does the user, and not only the team, gain value from it? Can the team roughly estimate the effort, finish it within one sprint or iteration, and clearly verify that it works? A user story that passes these checks is Independent, Negotiable, Valuable, Estimable, Small and Testable, the six qualities listed by the write-spec skill of Anthropic's product-management plugin in the knowledge-work-plugins repository.